Ana, a freelance developer, added a guard to the Anthropic SDK for Python that confirms a server reply has the expected shape, hoping for a friendlier error message. A reviewer objected, and she wants to know why.

`REVIEW.md` in anthropics/anthropic-sdk-python reports as Important a new runtime check of an API response, including a model's tool input, or a new runtime type check of input the caller's types cover, where the code could go on without it. A clearer error for a value that would fail anyway isn't a reason, and neither is being more idiomatic or robust.

Four cases are outside the rule: a null check on an optional value; a value that decides a security or permission question; a tool runner parsing a model's tool input into the tool's declared type; and reading into a possibly non-object error body where that read would otherwise throw, with the fields still passing through as-is.